A financial controller has two wishes. He wants variance analysis done his team's way whenever it comes up, and he wants someone to watch regulatory filings without his supervision. Claude Cowork plugins cover these with two different components.

Skills are encoded workflows, written as markdown files, that tell Claude how a team does something. Anthropic's deployment guide describes a variance analysis skill that knows which tables to query, what to compare against, and how the CFO likes the output formatted. A skill can be invoked directly via a slash command or triggered automatically when Claude recognizes it is relevant.

Subagents are autonomous workflows that Claude runs end to end without the user watching. The guide's examples are an agent that monitors regulatory filings across jurisdictions and flags what is material to the business, and one that checks a book of accounts for untracked revenue every Friday.